30-day data retention is required by Claude Fable 5.2, which isn't available under a legacy zero data retention (Legacy ZDR) arrangement unless Anthropic expressly authorizes it. An organization with Legacy ZDR that plans to replace `claude-opus-5-5` with `claude-fable-5-2` handles this before anything else. It either enables 30-day retention for the workspace or confirms eligibility with its Anthropic account team.